**Does thinking eat into the token limit when compacting?**

*The compaction response never shows thinking, so I assumed `max_tokens` measures only the summary text and can be set tightly.*

The limit is broader than that. On an on-demand compaction request (Claude Platform beta, header `compact-2026-09-04`), `max_tokens` is a ceiling on the entire call, and any thinking done before the summary counts against it even though the response omits that thinking. A call that hits the limit returns no summary, so allow space for a long one. Anthropic's example uses `max_tokens=16000`.

Claude Opus 5.6 writes long summaries, so 16,000 is the minimum to set on that model. At the `xhigh` or `max` effort level, raise it to at least 64,000 and stream the response.